**Q: Okay, so I can see our Claude Fable 5.1 conversations are losing thinking blocks when we trim history. But honestly, does that hurt anything? How would I even tell?**

Join the drop records to your eval results. Run the unchanged harness on the Claude API with `drop_block` set in the eval runner, so that invalidated `thinking` blocks are dropped instead of failing the request. Record each response's `input_transformations`, whose entries identify the dropped blocks, and join them to each conversation's eval score and token usage.

This run is Arm 2 of the three-arm protocol for preserved-thinking migrations. The joined data answers two questions: whether conversations that lost reasoning scored worse, and whether they used more tokens. It also gives the size of each difference.